**`MCP_PROTOCOL_NEGOTIATION=legacy` for Claude Code channel servers**

Setting `MCP_PROTOCOL_NEGOTIATION` to `legacy` keeps a channel server, meaning a Model Context Protocol (MCP) server that pushes messages into a Claude Code session, on the earlier handshake. This matters on Claude Code's v2 MCP runtime outside compatibility mode, where a channel server that negotiates protocol revision 2026-07-28 can't deliver channel messages and isn't registered as a channel. The setting has a side effect: Claude Code also stops asking your other MCP servers about revision 2026-07-28.